**The HTTP form is `event_deltas[]`, which obviously isn't a valid keyword argument. How does that translate to the Python client for Managed Agents?**

Leave off the brackets and pass a list. In the Python SDK, the session stream method under `client.beta` takes an `event_deltas` argument naming the event types to preview:

```python
stream = client.beta.sessions.events.stream(
    session_id=session.id,
    event_deltas=["agent.message"],
)
```

This opens the Claude Managed Agents session-level stream with live previews of assistant text, so `event_start` and `event_delta` events arrive while the model is generating, ahead of the buffered `agent.message`. The setting covers this connection only, and its previews cover the session's primary thread. The other accepted value is `agent.thinking`; anything else returns a 400.